A Claude Enterprise member can have a cap on spending even when no admin has set one for them personally. Lacking a per-user override, the member picks up the limit configured for their seat tier, the organization-wide default, or their group where group-based limits are in use. The Spend Limits API resolves this from a hierarchy of scope levels and calls the result the member's effective spend limit.